A design agency invites freelancers into its Slack as guests. The partners would like Claude to hold its replies whenever such a guest is in a channel, across the whole workspace. The developer has been turning Claude off by hand in each channel that a freelancer joins.

A workspace-level guest policy in the Claude Tag API replaces that chore. The API is in beta and open to Claude Enterprise organizations only. Get the workspace's `slws_` ID from List Slack Workspaces, then update it. In the Python SDK:

```python
client = anthropic.Anthropic()

workspace = client.beta.organization.claude_tag.slack_workspaces.update(
    "slws_011CZkZnWa7xPc3uJfZe5LgT",
    settings={"guest_policy": {"type": "restrict"}},
)

print(workspace.settings.guest_policy)
```

Under `restrict`, Claude doesn't answer while a guest is in a channel. The policy applies in each channel that doesn't set its own, and changing it can end Claude's running sessions in those channels.